Code that logs why Claude stopped, or that records the token counts for caching and for thinking, reads those values from the message response itself: the stop reason in one case, the `usage` object in the other. Code that parses a stream needs the list of streaming event types instead. Each of these belongs to the Claude API endpoint named Create a Message, whose reference lives at `https://platform.claude.com/docs/en/api/messages/create.md`.